Given a link to an artifact on claude.ai, Claude has to pick a tool to read it with. Release 2.1.277 of Claude Code, Anthropic's agentic coding tool, changed that choice away from WebFetch. For claude.ai artifact links Claude now turns to the Artifact tool, provided that tool is available.